A platform engineer packages a meeting bot into a container that has no speakers, microphone or screen. She needs the system-level steps that give the Zoom Video SDK for Linux something to treat as audio hardware.

For Docker or headless environments, the Zoom plugin's PulseAudio guide (partner-built/zoom-plugin in anthropics/knowledge-work-plugins) installs PulseAudio, loads a null sink named `virtual_speaker` and a null source named `virtual_mic` as virtual devices, and writes the Zoom config file:

```bash
apt-get update && apt-get install -y pulseaudio

pactl load-module module-null-sink sink_name=virtual_speaker
pactl load-module module-null-source source_name=virtual_mic

mkdir -p ~/.config
echo "[General]" > ~/.config/zoomus.conf
echo "system.audio.type=default" >> ~/.config/zoomus.conf
```

The guide gives this recipe but labels another route the better approach: using the SDK's own virtual audio speaker and mic inside the application.